A backend developer at a booking firm has a Java 8 service that works well. He wants it on Java 17 without anyone rewriting the logic his team already understands.

That is the job of the uplift command in the code-modernization plugin for Claude Code:

```
modernize-uplift <name> [source-version] [target-version]
```

It handles moves to a newer version of the same technology, such as .NET Framework to .NET 8, Java 8 to 17, or Spring Boot 2 to 3. His code stays, and only what the new version breaks is fixed. The work is driven by a catalog of the breaking changes that his code actually hits, called the delta catalog. One pilot unit goes first and its lessons are written down; the rest follows in batches. The proof is the same test suite run on both versions.